Unlinking a sign-in connection, the lasting app-to-account link in the Sign in with Claude beta, affects the user's three tokens on different schedules. The refresh token stops working at once. The access token stops working within a few minutes. The ID token stays valid until it expires, which is 10 minutes after issue. These outcomes are the same whether the app or the user does the unlinking.